AWS EventStream is the streaming format of Amazon Bedrock's `bedrock-runtime` integration, the one that serves Converse and InvokeModel. Claude Platform on AWS does not stream that way. It uses SSE, the same as the Claude API, and SSE is also the format on Amazon Bedrock's `bedrock-mantle`. Of the two Bedrock starting points, only `bedrock-runtime` faces a new streaming format after migrating.